**Timeline: how document creation reached the Box Agent**

Anthropic's case study on Box traces the path from customer request to a working capability in the Box Agent, the company's AI agent.

**The request.** Early customers of the new agent kept asking for a way to generate presentations, documents and other file formats.

**The estimate.** Box's team looked at building this in-house. The work would have included standing up a distributed code-execution environment across Box's data centers and holding it to the 5-nines (99.999%) reliability that customers expect. The team estimated months of engineering time and turned to Anthropic's Skills API instead.

**The integration.** Box chose to change as little as possible. Document generation went through the production gateway that already carries all of Box's LLM requests and handles logging, request counting and access control. Only two data paths were added: file upload going in and file download coming out. File versioning and ownership stayed the same, said Darryl Sladden, Staff Product Manager for AI at Box.

**An internal test.** A member of Box's team gave the agent a real contract and asked for redlines (marked-up edits) that moved the governing jurisdiction from New York to California. "We just waited two minutes, and it output the entire document," Sladden said. By his account it changed the state, the city and the additional clauses about court. Manual review would have taken an afternoon.

**The result.** Box went from concept to customer-facing document creation in weeks, about a month in total, and saved months of development time. The time that did not go into infrastructure was spent on making the agent useful inside the enterprise.